**No more unlimited watches: 30 minutes, or 10 with `-p`**

Thirty minutes became the longest a single watch could be set to run in Claude Code as of 2.1.271 (September 14, 2026), and single-prompt runs started with `-p` were held to 10 minutes. Instead of running with no timeout, a watch sent Claude a notification to re-arm it. Anyone who had relied on the no-timeout `persistent` option lost it in this release, because it was replaced by the mandatory deadline on Monitor watches.